"How people check Claude's work" is an Anthropic Education Report from September 2026 based on interviews with 129 Claude Academy participants. It discloses how its text was produced: the paper was fully written by a human and revised with the help of AI. Kristen Swanson designed the research, led the analysis and wrote the report, with feedback from Matt Gallivan, Jeff Olson and Erik Olesund.